Some people may attempt to sign in to a Claude for Government tenant and be turned away. The tenant administrator handles these cases under **Unplaced users**. On the tenant admin portal's Readiness page, which shows what blocks organizations from using Claude, the tenant-level check that surfaces such turned-away attempts is labeled **Review sign-in failures**.